`EVM Exec Wallet 1 - ETH - outflow fees (monthly)` is a TRES Finance rollup rule name built from a fallback pattern: `<wallet name> - <asset symbol> - <direction> <fees label>` with ` (<interval>)` appended. The label `fees` stands for `fees: ONLY`, while `include fees` and `exclude fees` stand for `fees: INCLUDE` and `fees: EXCLUDE`. A rule defined by one discriminating filter, a known method for instance, carries that filter in its name. The pattern applies only when existing rules reveal no clear convention, and it comes from the tres-rollup-rules skill in the TRES Finance plugin for Claude Code.